Claude Code shortened PwC's legacy code analysis engagements from six weeks to about two and a half days, according to partner Ussama Baggili. He told Anthropic that the typical discovery process had required significant effort in collecting and manually reviewing documentation, interviewing stakeholders, reviewing findings, iterating over interim deliverables and shaping the recommendation. Baggili said that the agent can perform the majority of these activities.